Memory stores in Claude Managed Agents (beta) cannot be modified through the Claude API from a `limited` cloud sandbox. Calls that create, update or delete a memory store or a memory return 403, as do calls that archive a memory store or redact a memory version. The key's owner makes no difference, and the error is already in force ahead of the staged rollout of other errors from December 14, 2026.